Sending a beta on only the first call of a conversation is not enough for visible notes between Claude's tool calls: every Messages API request that uses the setting carries it. Where it goes can depend on the platform. On Amazon Bedrock (bedrock-runtime), for instance, it is an entry in the `anthropic_beta` array of the request body. The identifier is `thinking-display-updates-2026-08-18`, and it accompanies `thinking.display` set to `"updates"`, the beta display setting for progress updates.

```json
"anthropic_beta": ["thinking-display-updates-2026-08-18"]
```